**Running the Inspector CLI with no global install**

On a machine where the MCP Inspector has not been installed globally, its CLI client can still test a Model Context Protocol server. Each command begins with `npx @modelcontextprotocol/inspector`, followed by `--cli`, the server, and the method. Where a global install does exist, that prefix is replaced by the installed binary, which is named `mcp-inspector`.

```bash
npx @modelcontextprotocol/inspector --cli node build/index.js --method tools/list
```